**Q: Results for Anthropic finance after adopting Claude Cowork?**

Anthropic reported in its guide "How teams at Anthropic use Claude Cowork" that the finance and strategy team's development velocity moved from weeks to hours. Non-technical team members built interactive dashboards without filing a ticket. Alerts changed as well: when a metric moves, Claude pulls the context and shows the likely driver alongside the number.

One account executive built a book-of-business dashboard, a view of the accounts he covers. It shows credit usage, per-account ARR (annual recurring revenue), momentum indicators and drill-downs, and he uses it multiple times a day. The guide adds that his manager uses it to look across every rep on her team.